**Decision guide: which Zoom technology should a bot use?**

These questions follow the recommendations of the meeting-bots guide in the Zoom plugin for Claude, a partner-built plugin in the anthropics/knowledge-work-plugins repository.

**What does the bot need to join?** The Zoom Meeting SDK joins Zoom meetings, and the Zoom Video SDK joins Video SDK sessions. For joining existing Zoom meetings and for transcription bots, the guide says to choose the Meeting SDK. For custom video sessions you control and for BYOS recording, it says to choose the Video SDK.

**How much functionality comes with each?** The Meeting SDK provides full meeting features and suits meeting bots and recording. The Video SDK provides core video features and suits custom video apps and telehealth.

**Should the bot be visible?** A Meeting SDK bot joins as a visible participant, and the guide recommends the Meeting SDK for Linux for bots. When the bot should be invisible, the alternative it names is Real-time Media Streams (RTMS), documented at https://developers.zoom.us/docs/rtms/.

**Which sample is the starting point?** Zoom has two for Linux. The modern one is the headless sample at github.com/zoom/meetingsdk-headless-linux-sample, and the traditional one is the raw recording sample at github.com/zoom/meetingsdk-linux-raw-recording-sample.

**What does the choice mean for deployment?** According to the guide, an SDK limitation allows one bot instance per meeting. It therefore recommends Kubernetes with 1 pod per bot, and an allocation of 2-4 GB RAM and 1-2 CPU cores for each bot.